**`environment_variable` credentials and self-hosted sandboxes**

The `environment_variable` credential type in a Claude Managed Agents (beta) vault gives the sandbox an opaque placeholder and substitutes the real secret at egress, when an outbound request leaves. This credential type is not supported with self-hosted sandboxes, the `self_hosted` environments in which your own worker runs the file and bash tools. The reason is that `environment_variable` credentials require Anthropic-managed egress.